**Q: I figured the `anthropic` gem throws the moment it sees a 429. Doesn't it?**

It doesn't. The Anthropic Ruby SDK raises `APIStatusError`, its exception for error answers from the service, only once the retry policy is done. Responses with status 408, 409, 429 or 5xx are retried first, as is whatever the `x-should-retry` header says to retry. Streams add a special case. An `error` event can arrive inside an otherwise successful stream, and it goes through the same `APIStatusError.for` factory, built off the already-open response. In that situation the error's `type`, taken from the body's `error.type`, tells you more than its `status` does.